# Decision guide: whose files are at risk when an agent is paused?

An operator of a self-hosted Claude Managed Agents server can pause an agent to interrupt its running sessions and refuse new work. A pause is not a backup. Whether a session keeps its files depends on where they are stored and what state the session is in. `/workspace` here means the session's storage volume, which is separate from the sandbox where commands run.

| Session | Risk to its files |
| --- | --- |
| Has no `/workspace` volume | The files go with the sandbox, and the pause ends that sandbox, even for an idle session. Unpausing doesn't restore them. |
| Terminated, archived, or deleted | The pause gives the volume no protection. It can be lost at any time. |
| Belongs to a coordinator (an agent that uses the paused agent as a subagent) that you left unpaused | The pause doesn't protect the coordinator's files. |
| Has a volume and has been idle for a long time | Idle time can keep counting during the pause. A session past its idle limit can lose `/workspace` soon after you unpause. |

**If you need the files,** make a copy. There are two routes: take the files from the container or pod while it is running, or mount the volume read-only. With either route, pick a tool that doesn't follow symbolic links, such as `tar`.

**If you plan to archive a session,** copy first. Archiving can't be undone, and the volume can be removed at the stack's next check, which can come at once.

**If the only risk is idle time,** an administrator can reset it with an update session request that changes nothing. Wait for the agent to reach `paused`, and send the requests just before you unpause.